Teams building AI agents face questions about which architecture pattern fits their problem, anywhere from one agent to multi-agent orchestration, and about the API capabilities, tool integration and memory management that production requires. They also need frameworks for security and compliance, strategies for teams and infrastructure that scale as models get better, and future-readiness indicators that help a system gain power from improved models with no added complexity. Each of these subjects is treated in "Building Effective AI Agents," a guide from Anthropic.